# Troubleshooting MCP Server Card discovery in a client

These entries are for developers whose Model Context Protocol (MCP) client looks up Server Cards, the static descriptions of remote servers introduced by SEP-2127 (created 2026-01-21, Final status).

**Symptom: nothing is served at `<streamable-http-url>/server-card`.**
Two ordinary explanations exist. First, that path is the reserved, recommended location, but a card may be hosted at any unreserved URI. Second, the server may have no card. Server Cards are an optional, additive extension, and a server that publishes none still works normally through a standard MCP connection and runtime discovery. A missing card is therefore no evidence of a broken server.

**Symptom: the client has only a domain name and no endpoint URL.**
Request `/.well-known/ai-catalog.json` on that domain. An AI Catalog, a protocol-agnostic mechanism for identifying AI artifacts, can be published there for automated domain-level discovery, and it can link to or embed multiple cards. The location is predictable and requires no advance knowledge of how the server is configured. It follows the `.well-known` URI pattern standardized by the IETF in RFC 8615, the same pattern behind OAuth 2.0 Authorization Server Metadata in RFC 8414. It is familiar to web developers and works with standard HTTP infrastructure such as caches, CDNs and load balancers.

**Symptom: a browser-based client cannot read the card, or the media type is unclear.**
Compare the deployment with `docs/discovery.md` in the `experimental-ext-server-card` repository, which specifies media types, the catalog format, and browser-oriented CORS and caching guidance.

**Symptom: the client opens connections to servers whose protocol version it does not speak.**
Read `supportedProtocolVersions` from the card first. That field lets the client determine whether it can attempt the connection.